A Business Associate Agreement (BAA) with Anthropic does not open Enterprise Frontier Safeguards (EFS, in beta) to organizations that process protected health information (PHI). On Claude Platform, Claude Platform on AWS, and Claude Models on Google Cloud (Anthropic managed), accepting the terms grants EFS access solely to organizations that don't process PHI. On Amazon Bedrock and Claude Models on Google Cloud (Google managed), EFS is not currently available with a BAA.